Claude Fable 5 was paired with faster, lighter models on Nate Schmidt's team at Cursor: the lighter models handled routine work, and Fable was brought in for problems where capability was the constraint. Schmidt said in Anthropic's July 2026 customer story that this combination was the most effective setup they had run. "If I'm getting into a really gnarly problem–the p99 of problems–the thing I'm trying to optimize for is time to solution," he said. "And I think Fable is the best model for solving our hardest problems."